**Q: An old team note claims PHP has no Claude client for Microsoft Foundry and that we'd need to hand-write HTTP calls. True?**

That note is wrong. Microsoft Foundry is one of the platforms that the Anthropic PHP SDK supports, and the class for it is `Anthropic\Foundry\Client`. You create the client by calling its static method `::withCredentials()`. The SDK is the `anthropic-ai/sdk` package and runs on PHP 8.1.0 or higher. Use the Foundry class for this platform rather than one of the Amazon Bedrock or Google Cloud classes, which belong to their own platforms. Anthropic's Microsoft Foundry setup guide has the detailed steps with code examples.